**Monitoring an unattended session that hits a usage limit**

A host watching an unattended Claude Agent SDK for TypeScript session gets two signals during waits as of release 0.3.280. At the start of a usage-limit wait it receives a `rate_limit_event` carrying `rejected` and `resetsAt`, and while sub-agent work is waiting the `api_retry` heartbeats keep arriving. Both belong to the unattended retry feature, identified by `CLAUDE_CODE_RETRY_WATCHDOG`.